**Q: Does the Claude Tag Bundles list return every Bundle, and in what order?**

Not every one. List Bundles in the Claude Tag beta API, `GET /v1/organizations/claude_tag/bundles`, returns the organization's Bundles but leaves out any Bundle that Claude Tag manages for itself. A Bundle is an object with a name, a description and instructions that can grant Plugins, GitHub repositories, credentials and domains. The list is ordered by `created_at`, with the most recently created Bundle first. If your count of Bundles comes from this endpoint, keep in mind that the ones Claude Tag manages for itself are not in it.